**Q: We're building a booking tool on Zoom workspaces. How are the reservation endpoints laid out?**

Reservations are nested under a workspace. The Zoom Rooms API inventory in the partner-built Zoom plugin (`rooms.md`, repository anthropics/knowledge-work-plugins) shows GET on `/workspaces/{workspaceId}/reservations` for listing a workspace's reservations (`listReservations`) and POST on the same path for creating one (`createReservation`). A single reservation lives at `/workspaces/{workspaceId}/reservations/{reservationId}`, where GET reads it, PATCH updates it (`updateReservation`) and DELETE removes it (`deleteReservation`). Adding one more segment lists the reservation's questionnaires:

```
GET /workspaces/{workspaceId}/reservations/{reservationId}/questionnaires
```

Each path is relative to the base URL `https://api.zoom.us/v2`.